A tool call present in a Claude API response is not always safe to execute: if the response is a refusal, the call's input may have been cut off partway. A hand-written Python streaming loop therefore exits in three cases: the turn ended, the answer has no `tool_use` blocks, or the request was refused. The matching `stop_reason` values are `"end_turn"` and `"refusal"`.

```python
tool_uses = [b for b in response.content if b.type == "tool_use"]
if not tool_uses or response.stop_reason in ("end_turn", "refusal"):
    break  # nothing to run
```